A platform engineer named Tomás wants to see each time a coding session obtained temporary access to his company's cloud accounts. His team uses Amazon, Google and one service that accepts identity tokens as they are.

The Compliance API has an activity type for this. `ccr_agent_proxy_anthropic_oidc_token_exchanged` records that the Claude Code agent proxy, which injects credentials into requests from Claude Code sessions, traded a minted identity token for short-lived credentials in the organization's own cloud.

```
GET /v1/compliance/activities?activity_types[]=ccr_agent_proxy_anthropic_oidc_token_exchanged
```

Tomás will find events for exchange targets only, such as "aws" and "gcp". Credentials configured with the "direct" target never appear under this type, because "direct" has no exchange step. Their absence is expected and does not indicate lost events.